No-thinking requests are possible on one of the two newest Sonnet models and impossible on the other. Claude Sonnet 5.6 cannot have its thinking switched off, so a Claude API request that tries the Sonnet 5.5 off switch fails with a 400. On Claude Sonnet 5.5, keep effort no higher than `high` and send this field:

```json
"thinking": {"type": "between_tools"}
```

The type to remember for that model is `between_tools`.